# How to draft two policy sections with Claude from staff answers

Claude Academy's nonprofit tutorial has the admin and the policy's signer settle six decisions for a one-page AI use policy: purpose; encouraged, ask-first and off-limits work; data handling; human review; tools; and the policy owner, Primary Owner, signer and review date. Claude can draft decisions 2 and 5 from staff's own words. This applies to Team and Enterprise plans.

1. Collect the anonymous staff check-in answers: what people already use AI for, what they would use it for if it were OK, and what data they want to use.
2. As an Owner, open the organization's Claude account. You govern this account, so using it before the policy is signed is fine.
3. Paste in the answers and ask for both sections. Part of the prompt for decision 2 reads:

```text
Sort the data types they named, plus these fixed rules [no client health or disability records; human review before anything external; no impersonation; no personal AI accounts for work], into a short ask-first list for higher-stakes work and a short not-permitted list. Use their language where you can.
```

   The prompt also asks Claude to group what staff already do and want to do into a short encouraged list, and to suggest which connectors to approve first and which to hold.
4. Go through the draft with the signer before any of it enters the policy.

When checking the tools section, confirm that it directs staff to the organization's Claude account instead of personal AI accounts, names the connectors and skills that are on (the source of most time savings), and says whether memory is on. The example organization, Riverbend Community Services, lists Google Drive and Gmail as connected and encouraged, marks Salesforce "not yet", and requires a word with the policy owner before anything else is connected.